Tomás, a consultant, belongs to two Claude Console organizations, one for his firm and one for a client project. On first launch, Claude Desktop on 3P shows him **Sign in with Claude Console**, and he wonders who will pay for his usage.

He sees that button because his administrator set `inferenceProvider` to `anthropic`, which uses Anthropic's Claude API, and configured neither a static key nor a credential helper. When he clicks it, the app opens his browser. He signs in there and picks a Claude Console (API) organization. Usage is billed to whichever organization he picks, so he should select his firm's organization for the firm's work. Claude Desktop stores the sign-in encrypted on his device and asks him to sign in again after about a month.